To tell how long an investigation took apart from how long the sourcing handoff took, a point between the two has to be recorded, or they merge into a single number. In the Claude for Manufacturing plugin, that point is the middle timestamp of the escape-to-RFQ (request for quote) metric belonging to Chain 5, the workflow triggered by a supplier-caused finding. Nobody can rebuild it after the fact, so it is captured at the moment the supplier-caused flag goes out. The `root-cause-capa` skill instructs Claude to stamp it as `determination_made_at` and to state its role in a single line.